Code that assumes the first content block of a Claude API response holds the answer can pick up the wrong block on Claude Mythos Preview and on Claude 5 and later models. These models think even when `thinking` is omitted from the request, so the opening blocks may be `thinking` blocks. Checking each block's `type` field avoids the mistake. Thinking also uses part of the output allowance, so size the limit accordingly: `max_tokens`, named `MaxTokens` in C# and Go and `maxTokens` in Java and PHP.